**Q: Why does `policy.yaml` in the claude-quickstarts NVIDIA OpenShell demo bother with `SESSION_ID` and `ENVIRONMENT_ID` placeholders? A wildcard looks simpler.**

OpenShell matches a request's method and path, not its credentials. With a wildcard in those positions, code in the sandbox could use the same allowed routes to move data to any other Claude Managed Agents session it had a credential for, including one in someone else's organization. So `on-work.sh`, the script run for each claimed session, fills in the real IDs before it creates the sandbox.

One wildcard remains: the work ID in the last two of the six routes. A work item is the queue entry a session gets when it has something to run, and the same risk applies to the heartbeat and stop of other work items in that environment.